A regional sales lead is midway through a chat with Claude about quarterly results when he remembers that he has to present them on Friday. He wants to know the quickest route from here to a presentation.

The route is Claude Slides, a dedicated starting point for slide decks. There are two ways in: he can ask for it in any conversation with Claude, including the one he already has open, or he can start from the Artifacts tab. Nate Parrott, the Anthropic product designer who built Claude Design, explained the reason for it in an article dated July 24, 2026. Claude Design is used for many kinds of visual communication, and decks became one of the most common things people made with it, so decks were given their own starting point.